# Code review: worker flags attached to the wrong command

This review covers a launch script for a self-hosted Claude Managed Agents (beta) environment that uses the `ant` CLI worker. The submitted line was:

```bash
ant beta:worker poll \
  --on-work ./start-sandbox.sh \
  --max-idle 120s \
  --max-concurrent-calls 4
```

**Finding: two of these flags do nothing here.** `--on-work` tells the poller to call a script per claimed work item instead of executing tools itself. In that mode, `ant beta:worker poll` disregards both `--max-idle` and `--max-concurrent-calls`. They belong on the `ant beta:worker run` command that `start-sandbox.sh` launches.

Suggested poller command:

```bash
ant beta:worker poll --on-work ./start-sandbox.sh
```

Suggested command for the script to start:

```bash
ant beta:worker run --max-idle 120s --max-concurrent-calls 4
```

**Why it matters.** If the script starts `run` without these flags, the defaults apply. `--max-idle` controls how long the worker waits on an idle session, and its default is `60s`, so `run` would exit after one idle minute and not the two the author wanted. Time spent idle with a `requires_action` stop reason is excluded from that count, and a value of `0` disables the timeout.

`--max-concurrent-calls` caps how many of a session's tool calls execute simultaneously. Its default of `1` makes them run one after another. The intended value of `4` allows concurrent execution, governed by the same rules the SDK applies, and `-1` removes the cap.

Had the author dropped `--on-work`, the original placement would have been correct, because the poller then runs sessions in process.